# Briefing: Status of Anthropic's Tunnels API and Its Certificates Resource

**Release stage.** Anthropic's Tunnels API is in research preview. Two conditions come with that stage. The API requires a beta header, and it may change without a deprecation period, so code written against it cannot count on a phase-out interval before a change takes effect. The required header is:

```http
anthropic-beta: mcp-tunnels-2026-06-22
```

**Relation to the Admin API.** The Tunnels API supersedes the Admin API endpoints at `/v1/organizations/tunnels`. Those older endpoints remain available during a migration window. The certificate paths of the newer API begin with `/v1/tunnels` instead, with no `organizations` segment.

**The Certificates resource.** Tunnel certificates are handled through four operations:

1. Create Tunnel Certificate
2. Get Tunnel Certificate
3. List Tunnel Certificates
4. Archive Tunnel Certificate

All four carry the same research preview terms, including the header requirement.

**A sample call.** To see the certificates that belong to a given tunnel, a client uses List Tunnel Certificates. It is a `GET` request to the tunnel's certificates path, where `{tunnel_id}` is a placeholder for the identifier of the tunnel:

```http
GET /v1/tunnels/{tunnel_id}/certificates
anthropic-beta: mcp-tunnels-2026-06-22
```

The path names a tunnel but no individual certificate, because the operation covers the tunnel's certificates as a group.